**Q: My memory update with a hash precondition didn't apply. Should I just resend the same request?**

Re-read first. In Claude Managed Agents memory stores (beta), an update carrying a `content_sha256` precondition takes effect only when the hash of the stored content equals the hash you read earlier. A mismatch means the content is no longer what you based your edit on. Fetch the memory again, work out your change against the fresh state, and retry with the new hash. In the Python SDK:

```python
fresh = client.beta.memory_stores.memories.retrieve(
    mem.id,
    memory_store_id=store.id,
)
client.beta.memory_stores.memories.update(
    memory_id=mem.id,
    memory_store_id=store.id,
    content="CORRECTED: Always use 2-space indentation.",
    precondition={"type": "content_sha256", "content_sha256": fresh.content_sha256},
)
```

Check `fresh.content` before the second call so your edit accounts for the other write.